**`claude-fable-5` and `fable` in the Claude Agent SDK for TypeScript**

`claude-fable-5` is a model identifier that the Claude Agent SDK for TypeScript added to its model types in version 0.3.170. The same release added `fable`, an alias, to those types. Both strings have therefore been part of the SDK model types since 0.3.170: the full identifier `claude-fable-5` and the short alias `fable`.